**Do I have to pull the summary out myself?**

*With threshold compaction on, do I need code that finds the summary and stores it for the next turn?*

Not if you are happy to continue from the summary alone. Threshold compaction is the Claude API's beta Messages feature (header `compact-2026-01-12`) that summarizes older context at a token trigger. The summary arrives as a `compaction` block inside `response.content`, so appending the whole content list in Python carries it forward with no special handling:

```python
messages.append({"role": "assistant", "content": response.content})
```

Run that line after every request, and append the full content rather than just the text, since the text alone would leave the block behind. Keep the `compact_20260112` edit in `context_management` on later requests too. A request that contains a `compaction` block without the edit returns a 400 error.